**Q: What is `matter-workspace` for in product-legal, and does everyone need it?**

Not everyone does. In Anthropic's claude-for-legal Product Counsel Plugin, `/product-legal:matter-workspace` is for multi-client private practice only. The command manages matter workspaces, and its options are new, list, switch, close and none. A matter workspace isolates each client or matter so that context does not leak across them. A lawyer in private practice who serves several clients can create a workspace, list the existing ones, switch between them and close them.